Your own data is out of an agent's reach until it is inside the sandbox of the session that the agent runs in. Claude Managed Agents, which is in beta, gets it there in two steps. You upload the data with the Files API, which gives you a file ID, and you then attach that ID to the session as a resource whose type is `file`. This two-step route does not describe Amazon Bedrock, where the Files API plays no part in getting files to a session.